**Which day does an overnight shift count toward?**

A shift that begins on one date and ends after midnight touches two calendar days, yet it has to be assigned to a day when hours are laid out per person per day. The default answer is the start day, and it holds unless the owner of the business has a policy that assigns such shifts differently. Claude is given this rule by the payroll-prep skill in Anthropic's Small Business plugin, as part of normalizing timesheets.